**"Query the log" mode of the internal-investigation skill**

"Query the log" is Mode 3 of the internal-investigation skill in the employment-legal plugin of Anthropic's claude-for-legal repository. It starts with the command `/employment-legal:investigation-query` or with any question phrased against the investigation, such as "what documents corroborate" or "what do we still need". The skill tells Claude to read the full investigation log before answering. Five query types are covered: factual, conflict, coverage, strength and Upjohn.